A startup founder asks Claude to analyze a competitor's ads, learns the competitor isn't indexed, and wonders why Claude stops to ask before adding it when the add is free. The QuickDesign skill, used with the QuickDesign CLI (`@quickdesign/cli`), tells Claude never to run `quickdesign spy add` silently and always to confirm with `AskUserQuestion` first.

The reason is that the add has effects even though it burns no user-visible credits. It hits Meta Ad Library, and it creates a public database row that other users will see in `spy brands` lists. The skill also has Claude set expectations in the plan summary before running the command:

> **Step:** Register `<brand>` in Spy Brands → fetch first batch of ads.
> **Cost:** 0 credits (server-side Meta API call).
> **Latency:** ~10s (Meta Ad Library scrape blocks the response).